The quiz that concludes the Claude Academy course AI Fluency for educators returns to three areas. The first is the 4D Framework itself. The second is how the 4D Framework applies to course design and to learning objectives. The third is the part the framework plays when assessments and learning materials are developed with AI.